**Adding, editing and archiving federation issuers from Rust (beta)**

A federation issuer can be archived but not deleted with the Anthropic Rust SDK. `archive(IssuerArchiveParams)` posts to `/v1/organizations/federation_issuers/{federation_issuer_id}/archive`. Adding an issuer is `create(IssuerCreateParams)`, a `POST` to `/v1/organizations/federation_issuers`. On the path ending in `/{federation_issuer_id}`, `retrieve(IssuerRetrieveParams)` sends a `GET` and `update(IssuerUpdateParams)` sends a `POST`. Those four calls resolve to `BetaFederationIssuer`. A `GET` on the collection path through `list(IssuerListParams)` resolves to `Page<BetaFederationIssuer>`. The beta accessor that groups them is `client.beta().organization().federation().issuers()`.

```text
client.beta().organization().federation().issuers().archive(IssuerArchiveParams)
    -> BetaFederationIssuer
```